A person working in Claude who needs a verified work email, a phone number or data about a company can look it up inside the same conversation instead of leaving the chat. The connector in the Claude marketplace built for this is RocketReach, which its listing describes as serving sales prospecting, lead generation, recruiting, enrichment and research.